**Something is sitting on the port Claude Code wants for an MCP OAuth login. How do I find what it is? I switch between a Windows laptop and other machines.**

Claude Code's `OAuth callback port <port> is already in use` message suggests the command to run. It identifies the process holding the port that Claude Code needs to receive the sign-in callback from a remote MCP server:

```text
lsof -ti:<port> -sTCP:LISTEN
```

On Windows, the suggested command is this one instead:

```text
netstat -ano | findstr :<port>
```

Replace `<port>` with the number from the error. Once you know the process, stop it or wait for it to finish. Then start the sign-in again, for example by selecting the server in `/mcp`.